**Q: Finance asked me whether upgrading our Haiku model will raise the bill. What are the per-token rates for 4.5 versus 5.5?**

The listed starting price is lower on the newer model. Claude Haiku 5.5 is priced from $0.10 per million input tokens and $0.50 per million output tokens. The legacy Claude Haiku 4.5 costs $1 / MTok for input and $5 / MTok for output, where MTok means one million tokens.

At those starting rates, Claude Haiku 5.5 costs a tenth as much per token in each direction. Keep the word "from" in what you send to finance: $0.10 / $0.50 is where Claude Haiku 5.5 pricing begins, so check the full price list before you commit to a forecast.